A community legal skill that ships regulations, statutes, procedures, forms or checklists tied to current law in its `references/` folder needs a way to state how current that material is. In Anthropic's claude-for-legal repository, the legal-builder-hub plugin asks authors to make that declaration in `SKILL.md` frontmatter. Four keys carry it: the date of the last check, how long the check holds, the kind of content, and where it was checked.

```yaml
last_verified: 2026-04-15
freshness_window: 6 months
freshness_category: regulatory
verified_against:
  - https://www.ecfr.gov/current/title-16/part-312
```